**A policy error in `/plugin` for a marketplace that was never registered**

An outdated `enabledPlugins` entry can point at a marketplace that no one has registered, so Claude Code cannot locate it. One might expect a not-found message, yet `/plugin` displays a policy error and the plugin stays unloaded. Two managed configurations produce this result: an allowlist of any kind in `strictKnownMarketplaces`, or a `blockedMarketplaces` list that names some source besides `skills-dir`.